Before lending her spare workstation to a colleague, Ingrid, a backend developer, ended its login remotely from Claude's settings. The browser on that machine now asks for a login, as she expected. Claude Code on the same workstation, however, still works without one.

Both results match how Claude's session termination behaves. When a session is terminated from the Active sessions list (Settings > Account, or "Where you're logged in" in the updated Settings layout), the device has to log in again before it can access the Claude account. Claude Code is the exception: terminating the session doesn't log it out, and it stays logged in. Ingrid should not treat the remote "Log out" action as having removed Claude Code access from that workstation.